Nadia runs a small coffee roastery, and her two copywriters keep disagreeing about how the company should sound. One calls it "friendly", the other "expert", and neither word settles anything.

The brand-review skill (`/brand-review`) in Anthropic's Marketing plugin, from the anthropics/knowledge-work-plugins repository, defines or evaluates brand voice by placing attributes on seven spectrums, each with two ends:

- Formality: formal, institutional vs. casual, conversational
- Authority: expert, authoritative vs. peer-level, collaborative
- Emotion: warm, empathetic vs. direct, matter-of-fact
- Complexity: technical, precise vs. simple, accessible
- Energy: bold, energetic vs. calm, measured
- Humor: playful, witty vs. serious, earnest
- Innovation: cutting-edge, forward-looking vs. established, proven

Nadia and her writers can go through the list and mark where the roastery sits on each line, for instance toward casual on Formality and toward calm on Energy. The argument then concerns a position between two named ends.